**When a helper agent goes quiet**

Grace, a QA engineer, hands Claude Code a long test audit and goes to lunch. More than once she came back to find a delegated helper frozen partway through its reply, with no message, so she started setting a kitchen timer to check on it.

The helpers are subagents, agents that Claude Code runs for part of a job. Claude Code 2.1.113, released April 17, 2026, changed how a stuck one ends: subagents that stall mid-stream began failing with a clear error after 10 minutes instead of hanging silently.

The 10 minutes concern a stall in the middle of a streamed response. On 2.1.113 or newer, Grace can drop her timer and look for the error, then ask for that part of the audit again. She verifies her version with `claude --version`.